**Q: If I ask Claude, with the Zoom plugin installed, for a bot that auto-joins a meeting and records it, where is it told to begin?**

The routing rule in the plugin's `meeting-sdk/linux` skill (anthropics/knowledge-work-plugins) tells Claude to start with `meeting-sdk-bot.md` whenever a user asks for a bot that automatically joins a Zoom meeting and records it. That file describes a resilient bot with retry logic, and the skill also points to it for raw recording orchestration and the handoff to cloud recording. It is the place the skill sends people for a "raw recording permission denied" problem as well. From there the rule adds `zoom-rest-api` for tokens, scheduling or recording settings, and `zoom-webhooks` for retrieving cloud recordings after the meeting.